**Why is my pre-flight token count throwing "The block is bound to a different conversation"?**

*My agent counts tokens before every Claude Fable 5.1 call. The 400 comes from the counting step, and the real request never even goes out. Am I calling the counter wrong?*

Probably not. Claude Fable 5.1 has preserved thinking, which ties each thinking block to the system prompt, tools and messages that came before it. `/v1/messages/count_tokens` applies that check too, so a harness that counts before each request meets the 400 there first, ahead of the `/v1/messages` call.

With `thinking.block_binding.prefix_mismatch_behavior` in `error` mode, the same body would get the same 400 from `/v1/messages`. Look for whatever changed earlier content between requests, such as truncation, a re-rendered system prompt or a changed tool list.